# Troubleshooting: a Claude API setting appears to do nothing, or too much

**Thinking blocks arrive with no text.** Look for `thinking.display: "omitted"` in the request. The `display` field, added to extended thinking on March 16, 2026, was designed to produce exactly this response: thinking blocks still appeared, each with an empty `thinking` field. The `signature` stayed in the block so that multi-turn continuity was preserved. An empty field under this setting is the intended result.

**Hiding the thinking text did not lower the bill.** The purpose of `"omitted"` was faster streaming. Billing was unchanged at launch, so no saving should be expected from leaving the thinking content out.

**The 1M beta header is present, yet a long prompt fails.** Check both the model and the date. Anthropic announced on March 30, 2026 that the 1M token context window beta for Claude Sonnet 4.5 and Claude Sonnet 4 would retire on April 30, 2026. From then on, `context-1m-2025-08-07` had no effect on those models, and requests larger than the standard 200k-token context window returned an error. The fix was to migrate to Claude Sonnet 4.6 or Claude Opus 4.6, which supported the full 1M window at standard pricing without a beta header.

**The 300k output header does not seem to raise the cap.** Confirm which API and which model the request uses. The March 30, 2026 increase of the `max_tokens` cap to 300k was announced for the Message Batches API, on Claude Opus 4.6 and Claude Sonnet 4.6, with the `output-300k-2026-03-24` beta header included. It was intended for longer single-turn outputs: long-form content, structured data and large code generation tasks.